**Q: I'm writing a script to read the JSON from skill-creator's Post-hoc Analyzer. Where are the scores, the comparator's reasoning and the run summaries nested?**

They sit in three objects in the JSON that this agent, part of Anthropic's skill-creator plugin (`anthropics/claude-plugins-official`), writes after a blind comparison of two skills.

`comparison_summary` holds `winner`, `winner_skill`, `loser_skill` and `comparator_reasoning`, a brief summary of why the comparator chose the winner. `transcript_insights` holds `winner_execution_pattern` and `loser_execution_pattern`. `instruction_following` holds a `score` and an `issues` list for both `winner` and `loser`, as in the template's sample:

```json
"instruction_following": {
  "winner": {
    "score": 9,
    "issues": [
      "Minor: skipped optional logging step"
    ]
  },
  "loser": {
    "score": 6,
    "issues": [
      "Did not use the skill's formatting template",
      "Invented own approach instead of following step 3",
      "Missed the 'always validate output' instruction"
    ]
  }
}
```